Bedrock cross-region inference profiles carry names of the form `us.anthropic.*`, and an IAM pattern of `anthropic.*` fails to match them. That mismatch exists in anthropics/riv2025-long-horizon-coding-agent-demo, the archived repository from the AWS re:Invent 2025 demo. Its LEARNINGS.md says the correction belongs in the CDK stack, so that deployers do not have to patch permissions by hand. The policy with the overly narrow pattern is the CDK-generated `AgentCoreBedrockInvokePolicy`.